Nkechi, a platform engineer, runs Claude Code inside a container that mounts the credentials file from her laptop. She is about to sign out inside the container and asks whether the laptop itself will be affected.

It will be. Claude Code 2.1.348 changed signing out in a container that mounts `.credentials.json` so that it also signs out the host and erases the host's saved plugin secrets. Nkechi should expect to be signed out on the laptop and to lose the plugin secrets saved there.

The release changed a second effect of signing out, this one in VS Code: it now also turns off Remote Control in open chats. After she signs in again, the command `/remote-control` turns it back on.